After connecting the company login system to Claude, an identity administrator named Wei wants to know whether staff merely can use it or must use it. The Claude Compliance API separates those questions in the response of `GET /v1/compliance/organizations/{organization_id}/settings`.

Three boolean settings cover single sign-on (SSO):

- `sso_enabled` reports whether SSO is on (admin setting "Single sign-on (SSO)").
- `sso_claude_ai_enforced` reports whether SSO is required for Claude on every verified domain ("Require SSO for Claude").
- `sso_console_enforced` reports whether SSO is required for the Claude Console on every verified domain ("Require SSO for Console").

A true `sso_enabled` alone does not tell Wei that SSO is mandatory, so he reads the two enforcement settings as well. The organization must belong to his API key's organization hierarchy, otherwise the request returns 404.